**Who can turn on file checks?**

*I assumed every Claude Enterprise plan gets upload checking as a generally available feature. Is that right?*

That's wrong on two counts. File checks, the Inference hooks feature that lets your AI security server allow or deny files that members upload on claude.ai, are still in beta for Claude Enterprise organizations. Being on Enterprise also doesn't guarantee access, because some organizations can't use file checks at all. Organizations on a HIPAA-ready Enterprise plan are one example of those that are excluded. Confirm that your organization is eligible before you build a server-side review of uploads around this feature.